A game studio asked Claude for flavour text for every item in its fantasy RPG, submitted together from a Rust tool. The job has finished. The developer looks for a list of answers on the object that tracked its status and wonders how to get the text into the item database.

In the Claude API Rust SDK, results from the Message Batches API are read as a stream, one line at a time. He calls `results` with the batch ID, then pulls lines with `try_next` until none remain:

```rust
let batches = client.messages().batches();
let mut results = batches.results(&batch.id).await?;
while let Some(line) = results.try_next().await? {
    let id = line.custom_id;
    let outcome = line.result;
    // look up the item by id and handle outcome
}
```

Every line has a `custom_id`, the label he gave that request, and a `result`, a `MessageBatchResult` describing how it turned out.